**Reading plan information in Zoom Phone**

An app that retrieves plan information from Zoom Phone and also lists calling plans looks up a single granular OAuth scope name for both calls. The Phone Plans table kept by the Zoom plugin in the anthropics/knowledge-work-plugins repository shows the same values in the rows for List plan information and for List calling plans. That shared scope is `phone:read:list_calling_plans:admin` or `phone:read:list_calling_plans:master`.

```
List plan information   phone:read:list_calling_plans:master
List calling plans      phone:read:list_calling_plans:master
```